**Keeping both values when one header is spelled two ways**

An application may set a header once in lowercase and once capitalized, counting on two lines reaching the server. On version 1.x of the `anthropic` Python SDK for the Claude API, only the later entry survives, since header names are matched case-insensitively. Whether both values really matter is for the application's owner to decide. If they do, the answer is a single comma-joined header value under one spelling of the name.

```python
combined = ",".join(["first", "second"])
```